Both lines are on the screen: `relay authenticated`, and also `at capacity`. The engineer updating a bus depot's shift-roster assistant wonders whether the first one outweighs the second.

It doesn't. In a no-gap Docker Compose change to a Claude Enterprise MCP tunnel, a second Compose project, its name held in the shell variable `NEW`, starts beside the first. Its tunnel client passes only when this log shows `relay authenticated` and has no `at capacity` line:

```bash
docker compose -p "$NEW" logs tunnel-client
```

An `at capacity` line fails the check, and so does a missing `relay authenticated`. He stops there, leaves the first project running, and removes the new one before any retry:

```bash
docker compose -p "${NEW:?}" down
```

He also undoes or corrects the edit straight away, since the first project reads the same files when it restarts.